Step 2 of the Clinical Trial Initialization Skill, from Anthropic's anthropics/healthcare repository, collects five items for a drug intervention. Drug Name is the official or working name of the pharmaceutical or biologic. Drug Description gives the mechanism of action, formulation and route of administration in 2-3 sentences. Indication is the condition or disease the drug is intended to treat. Target Population describes the patients by age, disease stage, prior treatments and similar traits. Special Considerations records known safety concerns, prior clinical data and mechanism insights.